**Q: I'm drafting our roadmap and would love a sense of what everyone else has planned. How ambitious were companies about AI agents going into 2026?**

Most intended to take on harder work. In the survey behind the 2026 State of AI Agents Report, run by Anthropic with the research firm Material and summarized on December 9, 2025, 81% of organizations planned to tackle more complex agent use cases in 2026. Those plans included 39% developing agents for multi-step processes and 29% deploying agents for cross-functional projects. These figures record intentions that over 500 technical leaders stated in the survey, so they describe plans for 2026 and not results achieved.